**How to check the intervention step of the clinical-trial-protocol skill**

The clinical-trial-protocol skill in Anthropic's anthropics/healthcare GitHub repository is a Claude Code skill that drafts preliminary trial protocols for medical devices or drugs. Its Step 3 subskill, Clinical Protocol Intervention Details (`03-protocol-intervention.md`), writes Sections 6 and 7 and gives Claude a list of quality checks to run before finalizing. A reviewer can follow the same list in three passes.

1. **Count the subsections.** Section 6, Study Intervention, has to contain all of its required subsections, 6.1 through 6.6. Section 7, which covers discontinuation of the intervention and participant discontinuation or withdrawal, has to include all three of its subsections, 7.1 through 7.3.

2. **Read for fit with the intervention.** The skill serves two regulatory pathways, IDE for devices and IND for drugs, so the checklist asks whether the content is intervention-specific. Device terminology and drug terminology must each be used correctly, and the dose modifications section must be appropriate for the type of intervention under study.

3. **Confirm the bookkeeping.** Three items concern the state of the protocol as a whole. Claude is told to confirm that the new content was appended successfully to the existing protocol draft, that the protocol metadata was updated correctly, and that the total protocol now contains Sections 1-7. The metadata in question is kept in `waypoints/02_protocol_metadata.json`.

A protocol that passes these checks is still preliminary. The skill's README states that its output does not constitute official FDA or IRB determination or approval, and that it does not substitute for professional biostatistician review, FDA Pre-Submission meetings or legal review.